CODE_OF_CONDUCT.md in anthropics/k12-teacher-skills, Anthropic's GitHub repository for the agent skills included with Claude for Teachers, is an adaptation of an existing text. Its closing "Attribution" part states: "This Code of Conduct is adapted from the Contributor Covenant, version 2.1." The adapted document covers the project's commitment, expected and unacceptable behavior, scope, reporting and enforcement.